The treasury lead of a blockchain startup keeps Ether in several wallets and wonders whether each wallet needs its own ledger account. On Tres Finance the answer depends on the organization's cost basis mode. According to the tres-erp-rule-suggestions skill in the TRES Finance plugin for Claude Code, an organization in by_asset mode, where inventory is organized by asset class, does not split an asset by wallet. Multiple wallets holding the same asset share one inventory account.

The reason is that this arrangement matches the cost basis pool. In practice, the treasury lead needs a single rule with no wallet condition, and it covers every wallet that holds Ether:

```
asset_class=Ether → inventory_account=<ETH account>
```